Requests made without TLS are refused by a customer-held S3 bucket set up with Anthropic's Enterprise Frontier Safeguards (EFS) CloudFormation template, whoever sends them and whichever S3 action they attempt. The refusal covers the bucket itself as well as everything stored inside. It works through a `Bool` condition that matches when `aws:SecureTransport` equals `"false"`, attached to a `Deny` on `s3:*` with `Principal: "*"`. In the bucket policy, the statement carrying this rule has the ID `RequireTls`.